**I figured the safest move was to put our `pdf` skill in both our plugin and our MCP server, so everyone gets it one way or another. Any downside?**

There is one: the skill can show up twice in Claude Code. Suppose your plugin is called `my-plugin` and users add your MCP (Model Context Protocol) server under the name `docs`. If each of them carries a `pdf` skill, both the user and Claude can see two entries:

```
my-plugin:pdf
docs:pdf
```

Give each skill a single home. Choose the plugin when the skill is the same for all users, and choose the MCP server when the content depends on the user's account with your service.